Count forward from the day you restored the backup, by the length of your normal idle limit, to find the earliest point when a rolled-back self-hosted Claude Managed Agents deployment can delete idle sessions' files again. If the restore happened on a Monday and the limit is 7 days, the wait runs to the following Monday. Until then, idle cleanup, which clears `/workspace` files from long-idle sessions, remains disabled. Running release 0.17.x or earlier extends the pause until you upgrade.